**`disableSideloadFlags` and MCP servers**

The Claude Code managed setting `disableSideloadFlags` rejects `--mcp-config` unless every MCP server in it is an in-process `type: "sdk"` entry. A `--mcp-config` server whose name appears in the `allowedMcpConfigFlagServers` setting is still accepted, and a session with that server runs without `--plugin-dir` plugins. The setting leaves `.mcp.json`, `claude mcp add`, and servers a local Agent SDK application adds with `setMcpServers()` unrestricted, so pair it with the `allowedMcpServers` setting.